**Automating workspace provisioning with the Admin API on Claude Platform on AWS. Where does the workspace ID go for each operation, and what fixes the region?**

It never has to go in the `anthropic-workspace-id` header, since the Admin API workspace endpoints don't require it. Create and list operate on the organization as a whole. Get, update, and archive address one workspace and take its ID, such as `wrkspc_01AbCdEf23GhIj`, in the URL path. Region comes from the endpoint: a new workspace is bound to the AWS region of the endpoint that received the create call. Send it to the `us-west-2` endpoint and the result is a `us-west-2` workspace, accessible only through that region's endpoint, so your automation should choose the endpoint deliberately.